**Sketching retry logic for Claude message threads. What should happen on `thread_not_found`, and when do I stop retrying?**

For this Messages API beta (header `message-threads-2026-08-12`), recovery is called a replay:

1. Confirm that the 404 has `error.details.error_code: "thread_not_found"`.
2. Send the full conversation from your own copy in a new request with `"thread": {"type": "create"}`, including `system` and `tools`.
3. Continue from that response's `id`.

Stop replaying if a continue request returns `thread_not_found` again right after a replay. The API may be unable to store that conversation, for example because it is very large. In that case, send the conversation without the `thread` field, as an ordinary `POST /v1/messages` request carrying the full history.